Finding out who stands behind a plugin

Before his team adds anything to Claude, Okoro, an IT administrator at a mid-sized retailer, asks two questions: has anyone confirmed who the developer is, and what kind of tool is it? A backend developer has just asked him about the Treblle plugin.

The plugin's listing in the Claude plugin marketplace answers both. Its developer tier is Verified. The marketplace explains the label this way: "Verified plugins come from developers whose identity Anthropic has verified." What the tier states is therefore a check on the developer's identity. The listing also places Treblle under two categories, Engineering and APIs, which matches its purpose of giving read-only access to a user's Treblle APIs, endpoints, requests and related data. Okoro records the Verified tier and both categories in his review notes.